A landscaping estimator has three tools, for turf, paving and irrigation, each with six fields that can be omitted. Eighteen looked safe to the developer, who then added a fixed-format final quote with seven more such fields and went over a limit.

The estimator runs on Claude Opus 4.7 with both forms of structured outputs on Claude Platform: strict tool use (`strict: true`) for tool inputs and a JSON output schema for the response. On Claude 5.5 and earlier models, a request allows 24 optional parameters. Any parameter not listed in `required` is optional, and the count adds up strict tool schemas and JSON output schemas together. Here that makes 18 plus 7, or 25.

Modest schemas reach the limit quickly: four strict tools with six optional parameters each use all 24. Making parameters `required` where possible brings the total down.